Implementing streaming and tool use, constructing systematic prompt evaluation pipelines, understanding how retrieval augmented generation (RAG) systems work, and examining agent architectures are all activities within a single Claude Academy course. Streaming and tool use appear there as examples of core API features. The course, which deals with Claude models running on Google Cloud, is called "Claude on Google Cloud".